Melio, according to its listing on the Claude marketplace, is a Xero company. The listing says that Melio helps two groups of customers, U.S. small businesses and accounting firms, with three jobs: paying bills, getting paid, and managing cash flow. It also describes Melio as "Trusted by over 100,000 businesses," a figure that is Melio's own claim on the plugin's page.